A release agent on `claude-opus-5-6` has two custom tools: `security_scan`, which takes minutes, and `deploy`. The system prompt says to deploy only after a clean scan. The team plans to let the scan run in the background and assumes that the prompt is enough protection.

Background scans mean async tools on the Messages API: the scan call gets a `tool_result` with `status: "running"`, and Claude keeps working. During that time, Claude can call a risky tool such as `deploy` before an approval or a check has passed.

The requirement belongs in the application's code. The `deploy` handler consults the application's own record of the scan and refuses to run unless the scan finished and passed. It doesn't rely on how Claude read a tool result. Safe handling of tool output should be planned before the agent is built, most of all for steps such as deploys and payments.